The Set Workspace Rate Limits endpoint in Claude Platform's Rate Limits API handles a request in two stages. First it checks the entire request, including each `{type, value}` entry in `limits`, before touching anything; a single invalid entry fails the call with a 400 error and no limit changes. Once validation passes, it applies the entries one at a time. A failure in this second stage returns an error, but the entries applied before the failing one remain in place.